A junior attorney new to a software company's legal team notices that launch reviews close with a short menu of next steps. He asks a colleague whether that menu is fixed, since one review seemed to call for an option that was not on the usual list.

The menu is the next-steps decision tree at the end of the launch-review skill, part of the product-legal plugin in Anthropic's claude-for-legal GitHub repository. It has five default branches:

- draft the X
- escalate
- get more facts
- watch and wait
- something else

The skill describes these defaults as "a starting point, not a lock-in." Claude is told to customize the options to what the review just produced, so the branches can differ from one launch to the next. Whatever the tree ends up containing, the lawyer is the one who picks a branch.